**Can I reuse my server tool's input shape with `app.registerTool`?**

*I passed `{ name: z.string() }` as `inputSchema`, same as on my MCP server, and now Claude sees none of my view's tools.*

You can't reuse it. `app.registerTool`, the MCP Apps SDK function that registers an app tool inside a view, can't convert a plain object. That covers both raw JSON Schema and the `{ name: z.string() }` shape that server tools take. The view then responds to `tools/list` with an error, which hides its other tools from Claude too.

There are two fixes. Pass a schema object from a library that implements Standard Schema with JSON Schema output, such as zod 4.2 or later. Or, to write your own JSON Schema, set the `onlisttools` and `oncalltool` handlers instead.